Looking up one Claude model from a shell takes an API key, a model identifier or alias, and a single curl request. With the key stored in `ANTHROPIC_API_KEY` and the model in `MODEL_ID`, run:

```bash
curl https://api.anthropic.com/v1/models/$MODEL_ID \
    -H 'anthropic-version: 2026-10-21' \
    -H "Authorization: Bearer $ANTHROPIC_API_KEY"
```

Two headers go along with the URL: the API version `2026-10-21` and the bearer authorization. This request reaches Get a Model, the beta `GET /v1/models/{model_id}` endpoint of the Claude API.